A developer at a meal-planning startup wants customers to get into the app with the account they already use for Claude, and her manager asks what contract would cover that feature before anyone writes code. The feature is Claude Platform OAuth, and its status answers the question. Claude Platform OAuth is a Beta Service, meaning prerelease software. Anthropic provides it under two things together: your agreement with Anthropic, and the Service Specific Terms. The Commercial Terms of Service are one example of such an agreement.

She can send her manager both addresses: `https://www.anthropic.com/legal/commercial-terms` for the Commercial Terms of Service and `https://www.anthropic.com/legal/service-specific-terms` for the Service Specific Terms. In the planning ticket she should label the integration as prerelease, because the sign-in button and the Linked billing button both belong to this Beta Service.